`analysis/portfolio.html` is the file that Portfolio mode of the `modernize-assess` command writes, in the code-modernization plugin for Claude Code. Each system gets one row, under the columns System, Lang, KSLOC, Files, Complexity per KSLOC, Most complex file, Dep Freshness, Doc Coverage %, Complexity index and Risk. Cells in the index and Risk columns are graded from green to red. The page also carries a recommendation of 2–3 sentences naming the system that should go first and explaining why.